A delete without a version ID is the way to remove stragglers under `slab/` or `media/` before deleting an Amazon S3 storage destination in Enterprise Frontier Safeguards (EFS, beta) on Claude Platform. Use it only on objects that remain a few days after the retention period ended for the last data sent to the bucket, since earlier deletes lose data. The prefixes aren't empty yet at that point, because old versions and delete markers count as contents. The bucket's lifecycle rules clear those, which takes at least 3 days after each delete.